Files, repositories, agent prompts and deployments that your sessions use are the places to search for Claude credentials in a Claude Managed Agents (beta) `limited` sandbox migration. Vault credentials need a check as well, for API keys from any Claude organization. You return to all of these places once the Claude API calls have been moved out of the sandbox. Remove each API key that another organization owns, then repeat the search. It should show that no sandbox code makes a call from your list of calls to move and that no such key remains.